**Stating a quick tool's outcome explicitly**

A developer may want each tool result to state plainly that the call ended well or ended in an error, even for a lookup that returns instantly. The Claude API allows this on the first result of every application-run tool, and no wait tool entry has to be declared for it. The means is the `status` field of `tool_result`, set to `completed` or `failed`. A `failed` result needs non-empty text content.

```json
{
  "type": "tool_result",
  "tool_use_id": "toolu_01",
  "content": "Found 3 matching orders.",
  "status": "completed"
}
```